Rafael manages cloud spending for a media studio whose editors run Claude Desktop on Bedrock. The team has decided which class of AWS service its requests should use, and he needs to fix that choice centrally for everyone.

The managed configuration key for this is `inferenceBedrockServiceTier`, added in Claude Desktop v1.5186.0 on 2026-04-28. It sets the Bedrock service tier. The key is an enum, meaning that it takes one value from a fixed list, and the list has two entries: `flex` and `priority`.

For plist or registry deployment through MDM, Rafael uses the long name. The JSON version, for a local file or bootstrap remote configuration, drops the word Bedrock and becomes `inference.serviceTier`:

```json
{
  "inference": {
    "serviceTier": "priority"
  }
}
```

Switching to the other tier means replacing `priority` with `flex`.